A developer of a board-game scorekeeping bot in Ruby wants Claude to add points through a function, and is unsure how to read the arguments and hand back an integer total. With the Anthropic Ruby SDK's tool runner (beta), which runs tools on Claude's behalf, the logic belongs in the `call(input)` method of an `Anthropic::BaseTool` subclass.

Parameters are available as methods on the input object, such as `input.a` and `input.b`. The method can return a string, so a number gets `.to_s`:

```ruby
class CalculateSumInput < Anthropic::BaseModel
  required :a, Integer, doc: "First number"
  required :b, Integer, doc: "Second number"
end

class CalculateSum < Anthropic::BaseTool
  doc "Add two numbers together"
  input_schema CalculateSumInput

  def call(input)
    (input.a + input.b).to_s
  end
end
```

For a structured result such as a scoreboard, `call` encodes a hash with `JSON.generate({leader: "Ana", points: 42})` and returns that string.